**Cafeteria connector: raw SQL possible? Row limit?**

Yes, with limits. The Cafeteria connector for Claude can run ClickHouse SQL against documented Cafeteria tables, which hold Cafeteria's research on young consumers. The SQL is read-only, and results are capped at 1,000 rows. This route is meant for slices of the data that the connector's other tools, such as its ranked lists of most-mentioned names and its side-by-side brand analysis, don't cover. As with every query through the connector, the SQL is scoped server-side to the tables your organization is licensed for.